HOST_INACTIVE, HOST_NOT_FOUND and CANT_HOST_CONCURRENT are the host errors that the Zoom plugin for Claude lists in its error-code reference for the Zoom Meeting SDK for Web. HOST_INACTIVE (`3625`) means the meeting host is inactive, so the host should be contacted to activate the account. HOST_NOT_FOUND appears under two codes, `3702` and the alternate `3709`, and both call for verifying the host account. CANT_HOST_CONCURRENT (`3711`) means the host can't host multiple meetings, and the other meeting must be ended first.